**Q: `fly deploy` finished for our Agent Battle event server. My understanding is that participants get the URL and the workshop key, and I keep the admin key to myself. Correct?**

Correct. For Agent Battle (anthropics/cwc-workshops) on Fly.io, save both generated keys. The `WORKSHOP_KEY` value goes into the repo's `.env.event` under the name `LEADERBOARD_KEY` so that participants have it, and `ADMIN_KEY` stays with the presenter. Add the server's address to the same file and push:

```bash
EVENT_URL='https://<app-name>.fly.dev'
```

From then on the URL never changes, a restart is a button in the Fly dashboard, and the board snapshot is kept on the volume.